**New hire here. I tried some prompts in the Playground yesterday and can't find them today. A coworker mentioned our workspace has "its own key." Is that related?**

Very likely. Your coworker is describing customer-managed encryption keys (CMEK), where your organization supplies the key that encrypts its Claude Platform data. In any workspace that uses such a key, the Playground in the Claude Console changes: **History** and **Share** are both turned off, and new prompts and responses aren't saved in the browser.

That is expected behavior rather than a fault in your account. When a prompt or response in that workspace is worth keeping, copy it somewhere of your own before you leave the page.